The 2026 State of AI Agents Report is an Anthropic publication built on a survey that Anthropic ran in late 2025 in partnership with the research firm Material. The survey covered over 500 technical leaders in the United States, drawn from different company sizes and industries. Its aim was to understand how organizations were adopting AI agents at the time and what they planned to do next, including where these leaders saw opportunity in 2026.